`name` and `thinking` are two optional string fields on a `Turn`, the transcript entry of the hillclimb state schema (v2) that feeds eval reports.

```ts
name?:     string,   // tool name (tool_call / tool_result)
thinking?: string,   // assistant extended thinking (collapsible)
```

`name` applies to turns whose role is `tool_call` or `tool_result` and identifies the tool involved. `thinking` carries the assistant's extended thinking, and the hillclimb report presents it as collapsible content. Either field can be omitted, since the renderer shows what is present in the state and hides what is absent.